Halfway through a scheduled check of access records, a camping-gear rental site hits rate limits and the job stops. The developer's instinct is to wipe the progress file and start from zero. Simply rerunning is the right response. `axt-verify`, the open-source verifier for the Access Transparency transparency log (beta), uses exit status `3` for a run that could not complete, and `run` has by then saved what it verified to the `--state` file, where the next attempt begins. Causes include network errors, rate limiting, or server errors that lasted longer than the tool's retries, an unexpected response, and a state file or `--save` file that could not be written. Once the organization has had a successful run, a status `3` that will not go away should be escalated.